`content_size_bytes` and `content_sha256` are metadata fields on each `Memory` that `client.beta.memory_stores.memories.list` returns, and they are available without `view="full"`. That makes a quick printout of a Claude Managed Agents memory store (public beta, text files that persist across sessions) a short Python loop. Files are shown with size and a shortened hash, while `"memory_prefix"` entries, the directory-like nodes, are shown as a path with a slash:

```python
for m in client.beta.memory_stores.memories.list(store.id, path_prefix="/"):
    if m.type == "memory":
        print(f"{m.path}  ({m.content_size_bytes} bytes, sha={m.content_sha256[:8]})")
    else:  # "memory_prefix"
        print(f"{m.path}/")
```